A provenance footer that reads "raw table, freshness unknown" is, according to Anthropic's data team, a signal to verify an analytics agent's answer before forwarding it upstream. The footer is the note on each response from Anthropic's Claude-based analytics agent giving the answer's source tier, data freshness and data model owner. In June 2026 the team described it as one of the few mitigations it has for silent failures, meaning wrong answers that look plausible and get used without objection.